**The Claude for Legal practice profile**

A practice profile is the file from which the skills of a Claude for Legal plugin read how a team works. It survives plugin updates and lives at:

```
~/.claude/plugins/config/claude-for-legal/<plugin>/CLAUDE.md
```

Small fixes, such as a wrong escalation threshold, a new integration or a policy update, can be made by editing the file directly. When the practice shifts materially, for example with a new jurisdiction, a new CLM (contract lifecycle management system) or a new policy, the team re-runs `/<plugin>:cold-start-interview` for a full re-interview.